Leila is wiring buttons in a Windows app for community town halls. Her click handlers need the objects that create rooms or assign people, and she cannot tell where those objects come from.

In the Zoom Windows Meeting SDK, they arrive as arguments to callbacks on `IMeetingBOControllerEvent`, one callback for each breakout room role:

- `onHasCreatorRightsNotification(IBOCreator*)`
- `onHasAdminRightsNotification(IBOAdmin*)`
- `onHasAttendeeRightsNotification(IBOAttendee*)`
- `onHasDataHelperRightsNotification(IBOData*)`
- `onHasAssistantRightsNotification(IBOAssistant*)`

The example listener in the partner-built Zoom plugin's breakout rooms guide, in Anthropic's knowledge-work-plugins repository, stores each interface pointer when it is received and exposes it through an accessor method:

```cpp
void onHasCreatorRightsNotification(IBOCreator* pCreatorObj) override {
    m_boCreator = pCreatorObj;
}

IBOCreator* GetCreator() { return m_boCreator; }
```

Leila's handlers can call `GetCreator()`, `GetAdmin()`, `GetAttendee()`, `GetData()` or `GetAssistant()`. Each stored pointer starts as `nullptr` until its role is granted.